**Matching workers to the Zoom RTMS server's region**

Production deployments are advised to send each Zoom RTMS webhook to a worker located in the same region as the Zoom server. Doing so requires knowing that region, which is encoded in the hostname of the server URL, for example `rtms-sjc1.zoom.us`. Two lines of JavaScript parse out the hostname, take the piece after the first hyphen and strip its digits:

```javascript
const hostname = new URL(serverUrl).hostname;
const region = hostname.split('-')[1].replace(/[0-9]/g, '');
```

Both the recommendation and the code come from the RTMS webhooks reference in the Zoom plugin for Claude.